Unblocking the Claude Console for Claude Models on Google Cloud (Anthropic managed) in the Google Admin console takes the right person, possibly some patience, and one search term. The person is an administrator with the **Service Settings** privilege. The wait for the change to apply can be up to 24 hours. The search term that brings up the app is its client ID:

```text
713353885684-ipfv4m15r2hpjl35kb76napu1lghk3mc.apps.googleusercontent.com
```